On December 9, 2026, developers gained a way to keep Claude working while a slow tool call finishes. Two places supported it that day: the Messages API, where it arrived with general availability, and Claude Managed Agents, which was itself still in public beta. Anthropic named this capability async tools.